Vatsal Kaushik of Gumroad's customer support team described how his job changed after the company adopted Claude. In Anthropic's case study he said: "Claude has effectively promoted us customer supporters at Gumroad. Just months ago, we primarily answered creators' questions after they reached out. Now, not only do we resolve queries faster but also actively improve the platform by shipping features and squashing bugs."